A school district's timetable lives in an old desktop program that can only be operated by mouse and keyboard. Its lone developer kept macros with hard-coded screen positions, and they broke whenever a window moved. In late 2024 she asked whether Claude could operate the program instead.

Computer use was the matching capability. On October 22, 2024, Anthropic added computer use tools to the Claude API. They were Anthropic-defined, meaning Anthropic supplied the tool definitions rather than the developer designing her own. The tools were for use with the new Claude Sonnet 3.5, the upgraded version released on the API that same day, so she had to select that model. An updated tool, `computer_20250124`, followed on February 24, 2025, with commands such as `scroll` and `triple_click`, and it required the `computer-use-2025-01-24` beta header.